# Troubleshooting: tunnel requests fail right after a CA was revoked

**Applies to:** MCP tunnels in Claude Enterprise.

**Symptom.** An Owner revoked a certificate authority (CA) for the tunnel, and requests through one install of the tunnel stack began failing straight away.

**Likely cause.** That install may still use the revoked CA. Revoking a CA breaks requests immediately on every install that depends on it.

**How to confirm.** Print the install's CA fingerprint, a SHA-256 value of 64 hexadecimal characters. It tells you which CA under **Certificates** on the tunnel's page belongs to the install, so you can see whether the install uses the CA that was revoked.

Take care if the install uses your own server certificate. The file to fingerprint is the `ca.crt` of the CA that signed the `tls.crt` deployed on this install. That CA might be older than your newest one, and fingerprinting the newest file would then point you at the wrong entry. From the directory holding the correct `ca.crt`, run:

```bash
openssl x509 -in ca.crt -noout -fingerprint -sha256 | cut -d= -f2 | tr -d : | tr A-F a-f
```

**Fix.** Two actions end the failures: an Owner adds the CA again, or you replace the CA. Requests keep failing until one of them happens.

**Prevention.** Collect the fingerprint of each install before asking an Owner or Primary Owner to revoke a CA. On a release earlier than 3.0.0, the fingerprint comes from your Anthropic account team. Request it from them, and hold off on revoking any certificate until they have provided it.